**Q: I'm tired of typing "use Tailwind, named exports please" whenever I ask Claude Code for a React component. Can I stop repeating that?**

Yes, once those details are in the project's CLAUDE.md, the Markdown file in the project root that Claude Code reads automatically each session. Name the stack and list the conventions:

```markdown
# Project

This is a Next.js 15 app using the App Router, Tailwind, and Drizzle ORM.

# Code Style
- Use 2-space indentation
- Prefer named exports
```

With that in place, a plain request to create a React component is enough. Claude Code already knows that styling should be done with Tailwind and that the component should follow your code conventions, here named exports and 2-space indentation.